**Q: After publishing a new version of the edgartools skill, I have to update each analyst agent to point at it, don't I?**

Not in the research-desk workshop, the Claude Managed Agents exercise in Anthropic's cwc-workshops repository. The edgartools skill is the desk's versioned manual for pulling SEC data, shared by every analyst, and the workshop's agents reference it like this:

```ts
version: "latest"
```

Because of that setting, the next analyst session picks up a newly published version automatically. In Act 4 you improve `skills/edgartools/SKILL.md`, for instance by adding a pattern for segment revenue or insider Form 4s, publish the version, and leave the agents as they are.